A file in the Claude Files API can be given a lifetime between 1 hour and 90 days, with the clock starting at upload. Expressed in whole seconds, the allowed range runs from 3,600 to 7,776,000. Go programs using the Anthropic Go SDK (1.65.0 or later, no beta header) put that number in the `anthropic.FileUploadParams` field called `ExpiresInSeconds`.

```go
// f is an open file; this upload expires after 1 hour
meta, err := client.Files.Upload(ctx, anthropic.FileUploadParams{
    File:             anthropic.File(f, "upload_me.txt", "text/plain"),
    ExpiresInSeconds: anthropic.Int(3600),
})
```